What single grading script could cover a wine shop's Claude-powered assistant? Its developer keeps asking this. The assistant returns a style from a fixed list (red, white, rosé, sparkling) and also writes a paragraph on why the bottle suits the customer's dinner. String matching works on the first output and fails good paragraphs on the second.

An eval must turn each output into a score or a pass/fail, and `/claude-api build-eval` proposes the method that matches the output's shape. The deciding question is whether the output space is constrained or open-ended.

The style label is constrained, so a programmatic check such as exact match fits; it is deterministic and free. The paragraph is free-form prose with many valid phrasings, where a programmatic check is brittle and a judge fits. One option is pairwise blind comparison, in which a judge reads the input and two candidate outputs and picks the better one.